**One assistant turn, two IDs: `srvtoolu_01ABC123` and `toolu_01XYZ789`. Which do I answer?**

Answer only the `toolu_...` one. With the Claude API's tool search tool, the `srvtoolu_...` ID belongs to a `server_tool_use` block, which is Claude's call to the search. That search runs on Anthropic's servers, and its outcome is already in the response as a `tool_search_tool_result` block. If your next request includes a `tool_result` for the `srvtoolu_...` ID, the API rejects the request.

The `toolu_...` ID belongs to a `tool_use` block, in which Claude calls a tool that the search discovered, such as `get_weather`. Run that tool yourself, then send its `tool_result` in a user message, exactly as in standard tool use.